**A ready-made structure for comparing scorecards in Claude Cowork**

Checking interview scorecards against a rubric, then showing the agreement and the splits among interviewers, doesn't have to be designed from scratch in Claude Cowork. Recruiting skills with that structure built in come with the Human Resources plugin, and they are meant as a base to adapt. Among them is the skill for tracking and managing the stages of a recruiting pipeline, named `/recruiting-pipeline`.